Rosa manages the office of a small architecture practice. Several times a day she copies a paragraph out of a document, pastes it into a chat window, asks for a rewrite, and pastes the answer back, where she then repairs the formatting by hand. She wants the help to happen where the file already is.

Claude for Microsoft 365 removes that round trip. It is an add-in that appears inside Word, Excel, PowerPoint and Outlook, and Claude works directly on the files and spaces Rosa has open. After installing the add-in for the app she uses most, she can open a real document and ask for one change, such as refining a paragraph in Word or debugging a formula in Excel. Claude acts on the document in front of her, so nothing has to be pasted back.